**A fixed system prompt plus SDK-managed history**

Keeping the system prompt constant is the one condition placed on developers in a particular setup with Claude models that have preserved thinking, such as Claude Opus 5.5. In that setup an SDK holds the conversation history and the developer supplies the prompt. As long as the supplied text is identical throughout, nothing has to change for the prefix check, which invalidates thinking blocks when the content before them is altered. A prompt that gets regenerated with a new date or mode breaks the condition. The SDK in question is the Claude Agent SDK.